**"Request is prohibited by organization's policy"**

Ingrid administers Google Cloud for a wind-farm operator. She has connected BigQuery to Claude Tag, where engineers mention `@Claude` in channels, and granted both required roles. Every query still fails with `Request is prohibited by organization's policy`, and the error details contain a `vpcServiceControlsUniqueIdentifier`.

Those two strings point to VPC Service Controls, the Google Cloud feature that puts a perimeter around projects. When the project holding the BigQuery data is inside such a perimeter, queries from Claude Tag's BigQuery connector fail this way. The fix is an ingress rule on the perimeter that admits the service account created for Claude, allows any source (an access level of `*`), and targets `bigquery.googleapis.com` on that project. The rule leaves the perimeter unable to stop a leaked key for that account, so Ingrid deletes the downloaded key file once the connection works.